**Q: One of our memories changed overnight. Terraform's `anthropic_beta_memory` resource shows me when, but where do I see who did it?**

Look at the memory version rather than the memory. In the Anthropic Terraform provider, `anthropic_beta_memory` has two read-only timestamps in RFC 3339 format: `created_at`, when the memory was created, and `updated_at`, when it was last changed. Both are times and neither names an author.

To find who made the last change, take the resource's `memory_version_id`, the `memver_...` ID of the version that holds the current content. The `created_by` field on the memory version that this ID references tells you who made the change.